Handling a signing key rotation for the beta Access Transparency transparency log is a software upgrade. The verifier does not learn trusted keys from API responses. They are built into the binary, one or more per release, drawn from the key fingerprints that Anthropic publishes. On the rotation's switch date, the step to take is moving to the `axt-verify` release that contains the new key.